**Q: How do I write an allowlist of built-in tools for Claude Managed Agents instead of switching them off one by one?**

Disable everything in `default_config` (java, php: `defaultConfig`; csharp, go: `DefaultConfig`), then opt tools back in through `configs`. Each entry carries a `"name"`, `"enabled": True` and its own `"permission_policy"`. This Python entry for Claude Managed Agents (beta) leaves only `read` on:

```python
tools = [
    {
        "type": "agent_toolset_20260401",
        "default_config": {
            "enabled": False,
            "permission_policy": {"type": "always_ask"},
        },
        "configs": [
            {
                "name": "read",
                "enabled": True,
                "permission_policy": {"type": "always_allow"},
            },
        ],
    },
]
```

The `always_ask` policy in `default_config` covers future edits. If someone later enables a tool and gives it no policy of its own, that tool uses `always_ask`, so its calls wait for approval.